**A custom tool whose call still can't run in the background**

A logistics team has a slow `optimize_routes` custom tool. Sometimes Claude calls it from code that it writes, and the team trims tool definitions from later requests to keep them small. They want route results to arrive later in every case.

Async tools on the Claude API, which answer a call with `status: "running"` and send the outcome afterward, require a custom tool. Even so, three situations rule a call out:

1. Claude's code made the call, through programmatic tool calling.
2. The request no longer defines the tool.
3. The call's result contains `tool_reference` blocks.

The team should make only Claude's direct calls async and stop trimming the definition. It must stay in every later request of the conversation, even after the call ends, or the request returns a 400 error. Any `tool_reference` blocks go in one final result, sent as the call's first result once the tool finishes.